Two questions come up each morning at a crowdfunding platform: is this particular Anthropic access event really in the signed record, and has the record only grown since yesterday? The developer assumed both answers meant assembling hashes by hand. The Access Transparency transparency log, in beta on the Compliance API, has a shortcut for each under `https://api.anthropic.com/v1/compliance/transparency_log/`. `GET /inclusion` returns an inclusion proof for a single event. `GET /consistency` returns a consistency proof running from a checkpoint you already hold to the latest one; a checkpoint is the signed statement of the log's size and root hash.

Both endpoints are conveniences. Every proof can also be computed from the Merkle hash tiles at `GET /tile/{level}/{index}`. Whichever route the developer picks, the response is not accepted on trust: the returned hashes are verified against a signed checkpoint.